**Is there an enable flag for the Files API on self-hosted Claude Managed Agents? I can't find one.**

Choosing a file store is what turns it on. `files.store.backend` (`CMA_FILES__STORE__BACKEND`) tells the server where to keep the contents of files. It has no default, and the Files API stays off while it's unset.

| Value | Condition |
| --- | --- |
| `azure` | Needs `store.backend: postgres` |
| `gcs` | Needs `store.backend: postgres` |
| `s3` | Needs `store.backend: postgres` |
| `directory` | For servers on one host |

So `directory` is the only choice that doesn't depend on Postgres. Each backend also has its own location settings, such as `files.store.gcs.bucket` for `gcs` or `files.store.directory.path` for `directory`.